Getting a local copy of the stored certificate authority (CA) is the first Helm task when an MCP tunnel in Claude Enterprise switches to a CA that setup added. Look at your current directory first, because the export replaces a `ca.crt` file sitting there.

```bash
kubectl -n mcp-tunnel get secret mcp-tunnel -o jsonpath='{.data.ca\.crt}' | base64 -d > ca.crt
```

The data comes from the `ca.crt` key of the Secret named `mcp-tunnel`, which also holds the server certificate under `tls.crt`. Installs with a different install name substitute it for `mcp-tunnel`.